Lex from SigmaStudioz is the maker of a Claude marketplace plugin that carries the "Anthropic verified" label. That plugin, listed among the marketplace plugins on claude.com, is called Does It Make Sense?, and its name ends with a question mark. The listing credits the author with the words "By Lex from SigmaStudioz."